CrowdStrike Falcon Fusion, a plugin in the Claude marketplace for building Falcon Fusion workflows from natural language prompts, is made up of five specialized skills. They are orchestration, authoring, deployment, execution, and lookup file management. Its listing states that together these five skills cover the full lifecycle of a workflow.